**Q: After updating Claude Code, commands that always ran are getting blocked. I haven't touched my settings file in months. It does have a few comments in it, if that matters.**

The comments probably matter. Claude Code 2.1.359 (January 5, 2027) made a breaking change for settings files that contain a mistake, a comment or a trailing comma. The deny rules, ask rules and `sandbox` rules in such a file can now apply, which means they can block commands. An unchanged file can therefore behave differently after the update.

To find the affected files, run:

```
claude doctor
```

Fix each file it lists by removing comments and trailing commas and correcting any other mistake it contains.